Findings, gatekeeper issues and gatekeeper pull requests each come with a matched get-and-list pair of tools when Pi Security is added to Claude as a plugin. For findings, the pair is `pi_finding_get` and `pi_findings_list`. Gatekeeper issues have `pi_gatekeeper_issue_get` and `pi_gatekeeper_issues_list`, while gatekeeper pull requests have `pi_gatekeeper_pr_get` and `pi_gatekeeper_prs_list`. In every pair the get tool uses a singular noun and the list tool a plural one.